**Review notes on a draft Claude Code launch email**

An admin adapted this excerpt from the standard announcement in the Claude Code communications kit (Claude Help Center) and asked for a review before sending:

> **Subject:** Claude Code is live for [Engineering / your team]
>
> As of today you have access to Claude Code, an AI coding agent. Once it's running, try it on some code.

**Placeholder left in the subject line.** The kit's messages are draft copy. Every [bracketed placeholder] has to be replaced, and the wording should be rewritten in the organization's voice before anything goes out.

**The task is too generic.** "Try it on some code" gives nobody a starting point, and generic examples don't convert. Name one real bug or file from this company's codebase, along the lines of "fix the flaky test in `auth_test.go`". Any other example tasks should likewise be swapped for real bugs and modules.

**The data-handling paragraph is missing.** "Where does my code go?" will be the first reply, so the email should answer it up front. The kit's announcement makes these points:

- Claude Code runs on the user's machine and talks directly to Anthropic's API, with no third-party servers in the loop.
- It asks before editing files or running commands.
- Under the organization's Enterprise agreement, Anthropic does not use its code or prompts to train models.

The third statement is tied to the Enterprise agreement, so keep that condition in the sentence.

**No link backs up the paragraph.** Have a security or data-handling link ready, either the Data Usage page or the company's internal equivalent, and include it in the email.